Initialing each page of a PDF takes only one call in Anthropic's PDF Viewer plugin. The `annotations` list passed to the `add_annotations` action holds a separate annotation of type `image` for every page, and the whole batch is sent together through the `interact` tool. A three-page document would thus get three `image` entries in one list. This batching instruction is the last step in the workflow of the `/pdf-viewer:sign` command.